Expecting hands-off operation, the builder of a school timetable assistant chose the automatic permission setting. The agent still halts now and then with a tool call pending, and the Ruby client sends nothing back.

This is normal in Claude Managed Agents. A tool call pauses with `evaluated_permission` equal to `:ask` in two cases: the permission policy is `always_ask`, or it is `auto` and no determination was reached. The client therefore needs an answer path under `auto` too. It replies with `user.tool_confirmation`, using the paused event's `id`:

```ruby
if event.evaluated_permission == :ask
  client.beta.sessions.events.send_(
    session.id,
    events: [{
      type: "user.tool_confirmation",
      tool_use_id: event.id,
      result: "deny" # nobody is watching this run
    }]
  )
end
```

`result` is `"allow"` or `"deny"`. Deny when the run is unattended, and never allow every paused call.